**How Claude in Microsoft Foundry is billed and observed**

Claude in Microsoft Foundry gives Azure customers access to Claude models through Azure-native endpoints, and both its billing and its observability run through Azure. Charges go through the Azure Marketplace. Usage is denominated in Claude Consumption Units, abbreviated CCUs. The service meters that usage hourly and invoices it monthly in arrears, so a month's consumption appears on the customer's Azure bill after the usage has happened.

The word "unit" can suggest a pool of credits bought in advance, but CCUs do not work that way. They are not prepaid credits. A customer holds no CCU balance and makes no CCU commitment.

With no balance to check, a team that wants to see or predict its spending turns to Azure's standard tools. Three of them cover Claude usage:

| Azure tool | What it does for Claude usage |
| --- | --- |
| Cost Management | Monitors and forecasts costs |
| Azure Monitor | Tracks API usage, latency, and error rates |
| Azure Log Analytics | Queries and analyzes request/response logs |

Cost Management is the tool to open ahead of the monthly invoice, since it offers a forecast. Azure Monitor describes traffic and health, and Log Analytics supports closer study of the logged requests and responses.

Anthropic recommends logging activity on at least a 30-day rolling basis. A rolling window of that length lets a team understand its usage patterns and investigate potential issues after they occur.